**Code review: a Swift chat feature built on Claude for Foundation Models**

The change under review uses Claude for Foundation Models, the beta Swift package that runs Claude through Apple's Foundation Models framework:

```swift
let model = ClaudeLanguageModel(
  name: .sonnet5,
  auth: .proxied(headers: ["X-App-Token": "..."]),
  baseURL: URL(string: "https://api.example.com/claude")!
)
let session = LanguageModelSession(model: model, tools: [FindRestaurantsTool()])
// TODO: set cache TTL and place a cache breakpoint
// TODO: add a stop sequence
// TODO: count tokens before sending
let response = try await session.respond(to: prompt)
```

**First TODO: remove it.** The package already applies prompt caching on its own. Neither the cache's TTL (its lifetime) nor the placement of breakpoints can be configured, so there is no setting to add.

**Second TODO: cannot be done here.** Apple's Foundation Models provider protocol has no representation for stop sequences, which means the package doesn't offer them. If the aim is a predictable output shape, consider annotating a type with `@Generable` and requesting it with `generating:`. That is a different mechanism, and it needs a model whose capabilities include structured output, as all compiled-in constants do.

**Third TODO: also unavailable.** Token counting is not exposed by the package, so the send path should not be designed around it.

**A note on references.** The author looked for `LanguageModelSession` and `Tool` in the Claude API reference. Those types, along with `@Generable` and `Transcript`, are part of Apple's framework, and Apple's Foundation Models documentation describes them. The Claude API reference describes the Messages API that the package calls underneath.